Each user profile action in the `aws-external-anthropic` IAM namespace authorizes exactly one route on Claude Platform on AWS:

```text
CreateUserProfile               POST   /v1/user_profiles
ListUserProfiles                GET    /v1/user_profiles
GetUserProfile                  GET    /v1/user_profiles/{id}
UpdateUserProfile               POST   /v1/user_profiles/{id}
DeleteUserProfile               DELETE /v1/user_profiles/{id}
CreateUserProfileEnrollmentUrl  POST   /v1/user_profiles/{id}/enrollment_url
```

The enrollment URL route has a dedicated action, separate from both `CreateUserProfile` and `UpdateUserProfile`. All six are account-scoped and are granted with `Resource: "*"`.